A pub-quiz host uses an app to write each week's questions, and the app keeps repeating ones it produced a month ago. Each chat begins blank, so whatever Claude worked out about used topics and the crowd's taste is gone.

Claude Platform's memory tool addresses this loss. Claude writes what it learns into a directory of memory files that outlast the session, so its knowledge of the quiz grows week by week, and the whole history never has to sit in the context window at once. The tool works on Claude 4 and later models, and one entry in a Python SDK request enables it:

```python
message = client.messages.create(
    model="claude-opus-5-6",
    max_tokens=2048,
    messages=[{"role": "user", "content": "Write this week's quiz."}],
    tools=[{"type": "memory_20250818", "name": "memory"}],
)
```

The tool is client-side, so the app also needs a handler that runs the file operations Claude requests and keeps them inside `/memories`.